Which Anthropic organization a Claude Console link opens in depends on the browser's current sign-in. For that reason, someone setting up the Enterprise Frontier Safeguards beta on Claude Platform on AWS should sign in from AWS first: open the **Claude Platform on AWS** service page in the AWS Console, choose **Admin**, then click **Sign in**. That sequence also grants the Claude Console Admin role that the setup requires.